**Were the Claude Cookbook summarization scores measured on real client contracts? I want to know whether they predict what I'll get on my own documents.**

No. The evaluation data in "Summarization with Claude" (August 7, 2024) is entirely notional. Each document was either generated by Claude or taken from the SEC government website, so the recorded scores for the older models Claude 3.5 Sonnet and Claude 3 Haiku reflect that sample material.

The guide calls its results just the beginning and expects much better performance with real data. Its reasoning is that when you work with your actual documents, you know more about the specific problem set you are trying to solve.